Placement of a mid-conversation system message (a `{"role": "system", ...}` entry in the Claude API `messages` list, accepted by supporting models only) is restricted by both neighbors. Looking backward, the previous entry has to be a user message, or an `assistant` message that ends in server-tool use. Looking forward, there must be either nothing, because the system entry is last, or an `assistant` turn. It follows that a user message cannot sit immediately after it, and that it cannot be `messages[0]`.